**`agent.thread_message_sent` and the silent worker**

`agent.thread_message_sent` is the Claude Managed Agents (beta) event on which a subagent's reply travels to its coordinator, the agent that delegated the work. Live previews never include it, because they cover plain assistant text only. A worker thread whose whole output is its report therefore yields no preview deltas at all. This holds even when the client opened the right thread stream and set `event_deltas[]` correctly, so an empty preview does not prove that the opt-in is broken.